**Why reading only the last text block can lose the answer**

Long replies from the Claude API may be split across multiple text blocks, with the conclusion sitting in an earlier one. Code that keeps just the final block risks returning a fragment that lacks it. Concatenating all text blocks, and skipping other kinds such as `tool_use`, avoids the loss. That is how `ask_with_zoom_tool()`, the Python function in the Claude Cookbook zoom-tool recipe, computes its return value from the model's last message, `final`:

```python
answer = "\n".join(block.text for block in final.content if block.type == "text")
```